**Q: I've been going through the scientific-problem-selection skill in Anthropic's Bio-Research plugin. What does the last skill, number 8, actually do?**

Skill 8 is called "Integration and Synthesis," and it is the final individual skill in the scientific-problem-selection skill of the Bio-Research plugin, which lives in the GitHub repository anthropics/knowledge-work-plugins. Its job is to pull together everything produced in the earlier skills, such as ideation, risk assessment and adversity planning, and turn it into one coherent project plan together with a communication strategy. The end result is a complete package intended to show that the researcher chose the problem thoughtfully and planned the work rigorously.